Claude Duet, Anthropic's agent that acts on a user's behalf, asks for approval before important actions, and some steps fall outside any "don't ask me again" rule. Anthropic's examples are paying or sending money, deleting an order, and creating an account. How often the user has approved such a step before makes no difference: the rule does not cover it.